Pitch books and deal materials often call for a single page that profiles one company. In Anthropic's anthropics/financial-services repository on GitHub, the Investment Banking plugin covers that job with a command that produces a professional one-page strip profile on a branded PowerPoint template. The user names the company or gives its ticker, and an empty argument prompts the question "What company would you like to profile?" The command is written as follows:

```
/one-pager [company]
```